Looking through Terraform output, a junior engineer named Diego at a property management firm hits a long, unreadable string where he expected a tenant handbook. He needs to work out what the string is and what kind of file it represents.

He is reading a deployment, a configured instance of an agent, via the `anthropic_beta_deployment` data source in the Anthropic Terraform provider (public beta). The string sits among the `initial_events`, the events sent to each session immediately after creation, at this path:

```
initial_events.user_message.content.document.source.base64
```

The `base64` document source holds two read-only strings. One is `data`, the base64-encoded document data, which explains why the value is unreadable. The other is `media_type`, the MIME type of the document, such as "application/pdf". Diego checks `media_type` to learn the file's format and decodes `data` to recover the handbook.